**What URL and server name go into a Managed Agents agent for GitHub over MCP? I keep hunting for the field where my GitHub token belongs, too.**

The token has no place on the agent, since credentials go in a vault that the session attaches through `vaultIDs:`. In the Claude PHP SDK (1.0.0+), the MCP parts of a beta agent on `claude-opus-5-6` look like this:

```php
use Anthropic\Beta\Agents\BetaManagedAgentsMCPToolsetParams;
use Anthropic\Beta\Agents\BetaManagedAgentsURLMCPServerParams;

$agent = $client->beta->agents->create(
    name: 'GitHub Assistant',
    model: 'claude-opus-5-6',
    mcpServers: [
        BetaManagedAgentsURLMCPServerParams::with(
            name: 'github',
            url: 'https://api.githubcopilot.com/mcp/',
        ),
    ],
    tools: [
        BetaManagedAgentsMCPToolsetParams::with(mcpServerName: 'github'),
    ],
);
```

The string `'github'` appears twice: once as the server's `name`, and again as the toolset's `mcpServerName`, which refers to that declaration.